**Every turn fails over a refused thinking block**

A Claude Code session on v2.1.281 or earlier can get stuck, with each new turn rejected by the same 400, because those versions kept resending a `redacted_thinking` block the API had already refused. That behavior changed in v2.1.282. The way out is to run `claude update` and resume the session, and if the failure continues, to begin a conversation without the block by running `/clear`. The message that identifies this case is ``API Error: 400 ... Invalid `data` in `redacted_thinking` block``.